**Normalizing your own GUIDs before comparing labels (Inference hooks, Python)**

Comparisons against Microsoft Purview Information Protection labels work when the server's stored GUIDs use the form Anthropic sends: lowercase, no braces. In Inference hooks file checks (beta, Claude Enterprise), the AI security server finds each such label, with `type` `"mip"`, in the upload request called a file frame. For one `label` entry and a stored GUID:

```python
wanted = stored_guid.strip("{}").lower()
matches = label["type"] == "mip" and label["label_id"] == wanted
tenant = label["entra_tenant_id"]  # may be None
```

The tenant named by the label has the same form in `entra_tenant_id`, which is `null` unless exactly one is named as a GUID.